Margaret leads QA at a software vendor whose product connects to Zoom, and her company is a Zoom ISV partner. Her testers need several people in a meeting at once, in a place kept apart from everything the company runs day to day. Borrowing colleagues' accounts has become awkward.

The Zoom plugin's "Testing & Development Environment" guide, published in Anthropic's knowledge-work-plugins repository, lists an option that fits: the Zoom Developer Sandbox. According to the guide, it provides an isolated test environment with multiple test users.

The guide offers it specifically to ISV partners, who can request sandbox accounts. The route is to contact the Zoom partnership team, so Margaret's next step is to send that request. Developers outside the partner group have the guide's two other options: their own Zoom account, or test users created through the API with an admin account.